**Worked example: an inventory agent on the Claude API outgrows its first design**

A team builds a high-volume inventory agent on Claude Platform and manages its tool context by asking, at each point, where the tokens are going. Four features are available, each matched to one source of pressure: prompt caching for the cost of repeated definitions, tool search for definitions loaded upfront, context editing for old `tool_result` blocks (tool outputs kept in history), and programmatic tool calling for `tool_result` roundtrips.

At launch the agent has six stable tools. The team enables prompt caching on their definitions right away, accepting the 25 percent markup over base input pricing on cache writes because the second request that hits the cache repays it.

Later the agent reaches twelve tools, most of them unneeded on a typical turn. That passes the threshold of 10, so tool search goes in next.

Conversations then grow long, and stock lookups from early turns no longer matter. The team adds context editing to remove those old results.

Finally, logs show one chain recurring: look up a product, check stock, check open orders, fetch the supplier and fetch the lead time. Run conventionally, that is five roundtrips of `tool_use` and `tool_result`. With programmatic tool calling, Claude emits a single script that calls the five functions, and Anthropic's code execution sandbox executes it. None of the intermediate outputs enter the conversation history.

The sequence followed here, caching first, then tool search, then context editing, then programmatic tool calling, is a reasonable starting order for a high-volume agent.